A developer opens the output of an eval for a Claude-powered app and wants to know whether more attempts were executed than were ever graded. If the results are silent on this, only the bill will reveal the extra work. The results themselves should expose the gap between what ran and what received a score, and the runner (the script driving the eval) provides this by writing down the retry count with every attempt it records.